**A throwaway debug pod in an unrelated namespace managed to get a Claude API token through our Workload Identity Federation rule. How is that possible?**

Check the rule's `match` block. Workload Identity Federation (WIF) exchanges a pod's Kubernetes service account JWT for an Anthropic access token when a federation rule matches it. A `subject_prefix` of `system:serviceaccount:*` matches every service account in the cluster, so any pod can obtain a federated Anthropic token.

A missing `audience` matcher widens the exposure further. The rule then also accepts the cluster's default-audience tokens, which every pod already has projected, so the debug pod needed no special token volume.

Replace the wildcard with the full `system:serviceaccount:<namespace>:<name>` subject and require an `audience`.